# When Claude Code compacts by default

The auto-compact window in Claude Code is how full the context window can get before Claude Code compacts the conversation. A session in which nobody has set this window follows a general rule: compaction happens when the conversation reaches the model's context limit. Several kinds of session depart from that rule.

Sonnet 4.6 and Opus 4.6 compact at the 200K boundary when they run without extended context. Sessions on a model ID that Claude Code doesn't recognize, such as an alias defined by an LLM gateway, compact at whatever context window Claude Code assumes for that ID. Cloud sessions can compact before any of these thresholds.

The largest group of exceptions is the current models with a native 1M window: the Fable models, Sonnet 5 and later, Haiku 5.5, and Opus 4.7 and later. Like every session by default, sessions on these models use `auto`, a window that Anthropic tunes per model for the best cost and performance and recommends as the setting to keep. For these models `auto` is 400K, and compaction runs at about 367K tokens, or later in some cases.

Cost is the reason for stopping well short of 1M. When compaction runs sooner, the requests that follow are smaller, so a long session uses fewer tokens. Claude Code signals that a session is on `auto` at 400K with a notice like this one:

```text
This session is on auto, which now autocompacts near 400k tokens instead of 1m to lower the cost of long sessions. To opt out, run /autocompact 1m.
```

No action is required after the notice. It describes the recommended setting and names the command for anyone who wants the full window.